**Can I message my agent while the session is waiting on a tool call?**

I thought `requires_action` meant I had to answer the call first or get a 400.

That changes when a Claude Managed Agents session was created with async tools, the setting that lets the agent work while calls run. A `user.message` is accepted at `requires_action`, and a `system.message` can follow it in the same request. The agent might reply before the open calls end or after. Except after some stops, your message neither answers nor cancels a call, so you still owe that call its answer.

Some requests at `requires_action` still return a 400, such as a `user.define_outcome`, or a `user.message` sent with a `user.interrupt` in one request. A `user.message` at the session's budget also gets a 400.